**Q: Claude Team plan: is the chat history I see the only copy of what I've sent?**

The visible history is not the whole picture. For Claude Team and Enterprise plans, data is held in two ways. First, prompts and conversations are maintained in the product so that you can view your conversation history. Second, Anthropic retains data in its backend systems as well.

The distinction matters when you remove something. Deleting a chat takes it out of the history that is visible to you, while backend retention is a separate matter that Anthropic describes in its own guidance. This applies to Anthropic's commercial products, such as Claude for Work; accounts on the consumer Free, Pro and Max plans follow different guidance.